When a champion changes jobs, the question becomes whether their new employer fits what the user's company sells and who it sells to. Claude answers it by finding the new company in Common Room, noting owner, customer status and open opportunity, or by turning to Prospector data if the company isn't there, and then rating the fit. The move itself shows up in the contact's `jobChangeDate` and `previousCompany` properties, with the new `domain` inside `currentCompany`. This check belongs to the contact-research skill in the Common Room plugin.